A platform needs a clear signal for when to stop sending a customer's traffic through Enterprise Frontier Safeguards (EFS). That signal is the value `rejected` on the customer's user profile, and seeing it means the traffic should be moved off EFS. It appears in `programs.efs.status`, or `Programs.Efs.Status` for C# and Go code. Customers on zero data retention (ZDR) in place of EFS are handled under the ZDR stopping rules.